**I assumed the lead session in a Claude Code agent team signs off on shutdowns, since it's in charge. So why does it say only a teammate can approve one?**

The roles run the other way: the teammate receives the shutdown request and approves it. To shut a teammate down, a `shutdown_request` message is sent to that teammate. When a session that isn't running as a teammate sends a shutdown approval, Claude Code refuses it, and the sending session's tool result reads:

```text
Only a teammate can approve a shutdown request, and this session is not running as one. Nothing was sent. To shut down a teammate, send that teammate a shutdown_request message. The teammate is the one that approves it.
```

The refused approval has no effect. Nothing was sent, and nothing shut down.